**What details does the Resume Generator demo collect about a person?**

*I was chatting with a coworker about the Claude Agent SDK resume demo, and neither of us knew what it actually hunts for once it starts searching. Just job titles, or more than that?*

More than that. While researching, the Resume Generator demo in the anthropics/claude-agent-sdk-demos repository gathers four kinds of information: the person's current role, their past experience, their education and their skills. It finds this material with `WebSearch`, looking at LinkedIn, company pages, news and GitHub. Collecting these details is the second of the demo's four steps. The last two steps turn them into a one-page `.docx` resume by generating a script that uses the `docx` library and then running it.